**From a tool call's arguments to `int` and `string` variables**

Imagine a tool that takes a `city` string and a `days` integer, called in a response from the Claude API's beta Messages endpoint. Getting those values into typed C# variables takes three moves with the Anthropic SDK. Narrow the `BetaContentBlock` using `TryPickToolUse`, look up the argument by key, and call the extractor that suits its type. The lookup works because the arguments arrive as a read-only dictionary from `string` to `JsonElement`, exposed as `Input` on `BetaToolUseBlock`.

```csharp
if (block.TryPickToolUse(out BetaToolUseBlock? tu))
{
    string city = tu.Input["city"].GetString()!;
    int days = tu.Input["days"].GetInt32();
}
```